# Hosts out first, hosts back last: sequencing a rollback with grants

Workload authorization grants (WAG) are a beta feature of self-hosted Claude Managed Agents. The server signs a short-lived JSON Web Token that identifies an agent and trades it at an authorization server for an OAuth access token. A `wag` credential in a vault ties this exchange to one MCP server.

A rollback can disturb that link. Restoring a backup may remove a `wag` credential, and the loss doesn't end the traffic. Sessions go on calling the same MCP server, using some other credential or none.

The old release therefore follows a rule about two kinds of host: the host of every `wag` credential and the host of every authorization server. Neither kind may appear in the old release's `mcp` lists or in `CMA_MCP__ALLOWED_HOSTNAMES`. A server sometimes can't start because a different setting still names those hosts. In that case, remove them from that setting too, together with any entry that the removal empties.

When the target release supports grants, the hosts return only at the end of this sequence:

1. Set `agent_identity.wag`.
2. Replace each `wag` credential that is missing or changed, in the same way that you first gave the agent access.
3. If you restored a backup, redo every deletion that you made after the backup was taken.
4. Also after a restore, stop an agent's access again if you had stopped it earlier.
5. Put back the hosts and entries that you removed.

Steps 3 and 4 are needed because a restore can undo changes that were made after the backup.